**Questions and Answers about anthropics/knowledge-work-plugins**

*What does the repository contain?*
It holds plugins that make Claude a specialist for your role, team and company. Claude Cowork is the product they were built for, and Claude Code can use them too.

*How many plugins did Anthropic open-source there?*
Eleven, which Anthropic says were built and inspired by its own work: bio-research, cowork-plugin-management, customer-support, data, enterprise-search, finance, legal, marketing, product-management, productivity and sales.

*Is that every Claude plugin?*
No. The repository hosts Anthropic's own plugins only, and its `.claude-plugin/marketplace.json` is not the list of all Claude plugins. The place to find plugins is claude.ai/plugins.

*Can I add my plugin through a pull request?*
Pull requests to the repository are not actively maintained. Submissions go to claude.ai/directory/manage.

*Which plugin helps me build or change a plugin?*
That is the job of cowork-plugin-management, which creates new plugins or customizes existing ones for an organization's specific tools and workflows. It is the one plugin of the 11 with no connectors listed.

*How do I install one?*
Cowork users install from claude.com/plugins. Claude Code users add the marketplace and afterwards install the plugin they want, shown here for sales:

```bash
claude plugin marketplace add anthropics/knowledge-work-plugins
claude plugin install sales@knowledge-work-plugins
```